**Someone on my team removed a scheduled task, and its sessions went with it. How long until the Compliance API feed logs those session deletions?**

It won't log them, so there is nothing to wait for. The Activity Feed uses the `ccr_session_deleted` activity to record the deletion of a session in the cloud, but sessions that are deleted because a user deleted a scheduled task get no such activity.

This case is different from a late arrival. When the Compliance API or your retention policy deletes a session's chat, `ccr_session_deleted` can take hours or days to appear, and querying older time windows again picks it up. For sessions removed with a scheduled task, querying again finds nothing.